During code review at a logistics startup, Ingrid notices that a teammate handles a refused note save by running a regular expression over the error's text to find which location was taken. She asks whether there is a more dependable place to read that from.

There is. For a `memory_path_conflict_error` in the beta Memories API for Claude Managed Agents, code should use the `conflicting_path` and `conflicting_memory_id` fields instead of `message`. All three are optional strings.

`conflicting_path` is the path that blocked the write. It can be the requested path itself, or the path of a memory that is an ancestor or descendant of it. A create at `/notes/todo.md`, for example, could be blocked by a memory at `/notes`. `conflicting_memory_id` gives the blocking memory's ID. Ingrid asks for the regular expression to be replaced with reads of those two fields.